Claude Sonnet 5 is one of the models absent from the Mid-conversation system messages page of the Claude API documentation. It does not accept `role: "system"` messages placed partway through a conversation. Three features go with those messages and are therefore unavailable on Claude Sonnet 5 too: `tool_addition`, `tool_removal` and `clear_at`. A harness that switches a conversation onto this model has to send it a request without those messages, placing current instructions and tools in the top-level `system` and `tools`.